**Q: I keep seeing LlamaIndex mentioned next to Claude examples. What is it, exactly?**

LlamaIndex is a data framework for applications built on large language models (LLMs), specifically the ones that benefit from context augmentation. That is the description given in the README of the LlamaIndex folder in Anthropic's Claude Cookbooks repository. The framework's code lives on GitHub in the repository run-llama/llama_index, at https://github.com/run-llama/llama_index, and its documentation is at https://docs.llamaindex.ai/en/stable/. The Claude Cookbooks (anthropics/claude-cookbooks) keep their LlamaIndex material under `third_party/LlamaIndex`, where notebooks show how to build LLM applications using Anthropic and LlamaIndex together.